**Q: I heard Cyera has Claude answering employee questions automatically, with nobody checking. Is that right?**

No, a person reviews the replies. Anthropic's case study says Cyera's Claude workflows share a shape: an agent takes the repetitive first pass, and a person reviews before anything ships. The internal Ask Claude channel, where employees post questions about Claude, follows it. A scheduled task checks the channel about every 30 minutes, reads new messages against Cyera's knowledge bases and past answers, and drafts replies for the owner's review. That arrangement cut daily triage of the channel from five or six hours to roughly 30 minutes.